**Q: Suppliers swap in compatible parts on me all the time. What is Claude supposed to do about that when I'm using the inventory-planner skill?**

It is supposed to bring the swap to you. The inventory-planner skill in Anthropic's small-business plugin warns against quietly accepting a vendor substitution. A different part number going onto a customer's equipment is the owner's call and sometimes a warranty question, never a shipping detail. The skill's bad example is a vendor swapping a compatible capacitor, the order being updated and nothing being said.

The skill tells Claude to report the substitution, give the part numbers both ways, and explain the effect on cover (how long your stock will last) if you reject it. The decision is then left to you.